Photos of the sides, a typed-out list of the colors, or the turns that did the mixing: a person with a scrambled 3x3 puzzle cube can start from any of these three when asking Claude for a solution. The cube in question is the six-color toy that turns. Requests of this kind are the intended use of cube-solver, the skill included in the Claude marketplace plugin Cube Solver.